A fast mode rate limit error on the Claude API leaves a developer two options. One is to wait for fast mode capacity by letting the Anthropic SDK's automatic retries run. The other is to fall back to standard speed: catch the rate limit error and resend the request without `speed: "fast"`. The fallback has a cost, which is a prompt cache miss, because requests at different speeds don't share cached prefixes.